**Q:** When is the earliest I can get the session object and my own user in the Zoom Video SDK for Windows?

**A:** Wait for the `onSessionJoin` callback. Before the session is joined, `sdk->getSessionInfo()` returns `nullptr`, so calling it ahead of `sdk->joinSession(context)` gives you nothing to work with. The Zoom plugin in Anthropic's knowledge-work-plugins repository gets the `IZoomVideoSDKSession` inside `onSessionJoin` and then calls `session->getMyself()` for the local user:

```cpp
// WRONG - not in session yet
IZoomVideoSDKSession* session = sdk->getSessionInfo();  // nullptr!
sdk->joinSession(context);

// CORRECT - wait for onSessionJoin callback
void onSessionJoin() {
    IZoomVideoSDKSession* session = sdk->getSessionInfo();  // Valid
    IZoomVideoSDKUser* myself = session->getMyself();       // Valid
}
```

At that point both the session pointer and the user pointer are valid.